**I host a plugin marketplace for Claude Code. What do I add to `marketplace.json` so everyone gets my changes automatically?**

Nothing you put in `marketplace.json` will do that, because the file has no field for turning on auto-update. The feature you want is background auto-update, which is Claude Code's unattended refresh of marketplaces and installed plugins after a session starts. For a marketplace you host, it is off by default, and you can't switch it on from the catalog side. Either each user enables it for your marketplace from `/plugin`, or an admin enables it in managed settings. Until one of them does, your pushes reach people only when they update manually.